A chief operating officer at an investment firm has to sketch where AI could fit into the work of both her public-equity analysts and her deal teams, and she wants a short list to start from. Anthropic's guide "The AI investment firm" lists four main use cases for Claude in front-office research and diligence. The first is updating and building models in Excel, where Claude edits workbooks directly. The second is processing events overnight, such as an earnings release. The third is researching the team's archives, with answers that cite multiple sources. The fourth is conducting deep research, diligence and red-teaming, which covers open questions such as sizing a market as well as arguing the bear case, the negative view, against the team's own thesis.